**Q: My MCP App embeds a website. I figured getting into Anthropic's directory would make the embed load automatically. Is that right?**

A listing alone isn't enough. For a directory connector in Claude, an embedded website loads only when two things are true: the listing has the Verified label, and the listing allows that website's origin.

Custom connectors, which are MCP servers added to Claude by URL without Anthropic review, follow a different rule. Where the capability is available, websites embedded in their MCP Apps load only after the person using Claude allows them in a conversation. In the directory case the listing decides, and in the custom case the user's permission does.